Hoping to run an experimental branch under a separate account, the developer of a hiking-trail description writer changes one variable to another account's ID and leaves the rest of the sign-in settings alone.

That edit cannot redirect the token. In Workload Identity Federation (WIF), where an identity provider's JWT is exchanged at `POST /v1/oauth/token` for a short-lived Claude API token, the federation rule decides which service account the token acts as. The matched rule also grants the OAuth scope that comes back in the response's `scope` field.

`ANTHROPIC_SERVICE_ACCOUNT_ID`, like the `service_account_id` request field, is optional. When it is supplied, the value must be the `svac_...` ID of the rule's own target service account. The developer can restore the original ID or unset the variable. Acting as a different account means setting `ANTHROPIC_FEDERATION_RULE_ID` to the `fdrl_...` ID of a rule that targets that account.